**Do I need to open inbound firewall ports so Anthropic can reach my self-hosted Claude Code runners?**

No. In a Claude Code self-hosted environment (public beta on Team and Enterprise plans, off by default), Anthropic needs no inbound connectivity to your network. The runner, which is the program on your hosts that executes cloud sessions, and the sessions it starts make outbound connections only. To get work, the runner polls `api.anthropic.com` over outbound HTTPS, and it posts setup-progress and failure events to the same host. That polling also serves as the runner's heartbeat, which is how Anthropic's control plane knows the runner is still alive. Your firewall work is on the egress side.